Edits to an existing OIDC federation rule are logged with old and new values in the Claude API's compliance activities feed. The field that was edited is labeled `name`, `description`, `attributes`, `match_audience`, `match_claims`, `match_condition`, `match_subject_prefix`, `target_id`, `target_lookup_attr`, `target_type`, `oauth_scope`, `token_lifetime_seconds`, `workspace_id`, `applies_to_all_workspaces` or `unspecified`. This label forms the `type` of an item in the optional `updates` array, beside `previous_value` and `current_value`. The edited rule is given by `federation_rule_id`, and `GET /v1/compliance/activities` lists the record as `platform_federation_rule_updated`.